"Orchestration mode is on: optimize for the most exhaustive, correct answer rather than the fastest one." With that sentence, Anthropic's Python example for the Claude API starts a session of default fan-out to parallel subagents. The rest of the message does not spell out standing consent, granularity guidance or quality patterns. It refers the model to the description of the Workflow tool, which runs the subagents, because the reminders are intentionally short. The constant that holds this message is `MODE_ENTER`.